**Choosing between the simple and reference custom tool loops in Claude Managed Agents (TypeScript)**

A custom tool in Claude Managed Agents (beta, under `client.beta` in `@anthropic-ai/sdk`) is one that your client executes. The session emits an `agent.custom_tool_use` event, and your code replies with a `user.custom_tool_result`. Two TypeScript loop patterns handle this exchange.

*The simple streaming loop* is a single `for await` over the event stream. It does not cope with dropped streams or restarts, and a tool error or a failed send stops it.

*The reference custom tool loop* is the starting point for a client that real users depend on, if either of these is true:

- A tool call can need approval.
- A tool call can take over 325 seconds.

The reference loop derives each call's state from the session's own events, so it can reconnect after losing the stream or resume in a restarted process. It answers several calls side by side and retries sends that fail.

Check two things before you switch:

1. **SDK version.** The reference loop needs `@anthropic-ai/sdk` 1.19.0 or later. That is the first release with permission policies on custom tools.
2. **Order of startup.** The two loops want opposite sequences.

| Loop | First step | Second step |
|---|---|---|
| Simple streaming loop | Open the stream | Send the `user.message` |
| Reference loop | Send the `user.message` | Start the loop |

The reference loop begins by reading the session history, and it exits immediately when the last turn in that history is over. Sending the message first gives it a turn to work on.